In the catalog refresh of the `seo-ai-visibility` skill (Anthropic's Small Business plugin), a product title passes scoring when it says in plain terms what the product is, runs under about 70 characters, and is neither a bare SKU (a stock code alone) nor a pile of keywords. A product description passes when it contains at least a few real sentences and answers four questions: what the product is, what it fits, what is included, and what makes it different.